**Opus only? The sample uses `claude-opus-5-6`.**

*Can I run the Claude Messages API tool loop with thinking on a Sonnet or Haiku model instead?*

Yes. `claude-opus-5-6` is one of twenty supported models for this loop, in which Claude thinks, calls a tool, and gets the result in a second request. Anthropic lists these, grouped here by name:

- **Sonnet:** `claude-sonnet-5-6`, `claude-sonnet-5-5`, `claude-sonnet-5`, `claude-sonnet-4-6`
- **Haiku:** `claude-haiku-5-5`, `claude-haiku-4-5-20251001`
- **Opus:** `claude-opus-5-6`, `claude-opus-5-5`, `claude-opus-5`, `claude-opus-4-8`, `claude-opus-4-7`, `claude-opus-4-6`, `claude-opus-4-5-20251101`
- **Fable:** `claude-fable-5-2`, `claude-fable-5-1`, `claude-fable-5`
- **Mythos:** `claude-mythos-5-2`, `claude-mythos-5-1`, `claude-mythos-5`, `claude-mythos-preview`

The ID goes in the request's `model` field, and the second request of the loop repeats it. Two of the IDs, for Haiku 4.5 and Opus 4.5, end in a date suffix.